No numbers to show for a call you made moments ago isn't necessarily a fault. With Claude Models on Google Cloud (Anthropic managed), it can take a few minutes for usage data to reach the Claude Console. A developer testing a newly set-up project should allow for that delay after the first API call before troubleshooting a blank Usage page.